# Lookup table: which Claude Opus 5.6 changes apply to your starting model

Find the model your Messages API code runs on today, then read the rows that list it.

| Change on Claude Opus 5.6 | Applies when starting from |
|---|---|
| Default effort falls from `high` to `medium` | Claude Opus 5, 4.8, 4.7, 4.6, 4.5, Claude Sonnet 5.5, Claude Sonnet 5 |
| Priority Tier isn't supported | Claude Opus 4.8, 4.7, 4.6, 4.5, 4.1 |
| Minimum cacheable prompt drops to 512 tokens | Claude Opus 4.8, 4.7, 4.6, 4.5, 4.1, and Claude Sonnet 5 (from 1,024) |
| Browser use tool is supported for tasks inside webpages | Claude Opus 4.7, 4.6, 4.5, 4.1 |
| Image limits rise from 1,568 to 2,576 pixels on the long edge, and from 1,568 to 4,784 visual tokens | Claude Opus 4.6, 4.5, 4.1 |
| The model writes its own progress updates in long agentic tasks | Claude Opus 4.6, 4.5, 4.1 |
| Context window grows from 200k to 1M tokens | Claude Opus 4.5, 4.1 |
| Thinking blocks (reasoning) from earlier turns stay in context as input tokens | Claude Opus 4.1, which strips them |

**Rows that arrive without work.** The lower caching minimum needs no code change, the 1M window needs no beta header, and high-resolution image support is automatic.

**Rows that call for action.** To keep your level on requests that omit effort, set `output_config.effort` (java, php: `outputConfig.effort`; csharp, go: `OutputConfig.Effort`) to `high`, or test several levels. Plan capacity separately if you hold a Priority Tier commitment. Switch coordinate-rescaling code to the higher image limits, because the lower ones can yield wrong point or bounding-box coordinates.